Finding out which model powers each listed agent in the public beta Anthropic Terraform provider means looking one level down, inside a nested attribute rather than at a top-level string. Only the model's identifier is available there, because a list returns nothing else about the model. On the `anthropic_beta_bedrock_agents` data source, that string is `id` within the `model` attribute of each entry in `items`.

```
items.model
  id (String)
```